Using the data controls API, a beta API called on the Claude API, to set keys and buckets for Enterprise Frontier Safeguards (EFS, beta) on Google Cloud's Agent Platform requires all of the following:

* A Claude Console organization that isn't managed through a cloud provider
* Proof that the customer owns each project that sends requests or holds a key or bucket
* Anthropic's approval to set keys and buckets

The setup guide from the Anthropic account team gives the full steps, including how to meet these requirements.